A freelance consultant ships a Claude Code plugin to several clients. One of them reports a confusing build failure, which turns out to be a settings file that was never there. She wants her command to look for the files it depends on before relying on them.

Inline bash `test` commands do this. The `build-env.md` example in the plugin-dev plugin's command-development skill (anthropics/claude-plugins-official) includes two resource existence checks:

```markdown
Check build script exists: !`test -x ${CLAUDE_PLUGIN_ROOT}/scripts/build.sh && echo "EXISTS" || echo "MISSING"`

Verify configuration available: !`test -f ${CLAUDE_PLUGIN_ROOT}/config/$1.json && echo "FOUND" || echo "NOT_FOUND"`
```

The first uses `test -x` on the build script and prints `EXISTS` or `MISSING`. The second uses `test -f` on the configuration file named after the environment argument `$1` and prints `FOUND` or `NOT_FOUND`. Both paths start from `${CLAUDE_PLUGIN_ROOT}`, which keeps them portable.